A game studio generates branching quest plots with Claude and shows writers a counter of how much reasoning has happened. An engineer added a watchdog that cancels and retries whenever the counter stands still for a few seconds. Healthy requests keep getting restarted.

The watchdog assumes a steady beat that the Claude API doesn't promise. The counter is fed by the estimated token count, a beta feature enabled with the `thinking-token-count-2026-05-13` header, which adds `estimated_tokens` to streamed `thinking_delta` events. These estimates come at uneven intervals, so a gap between two of them is no evidence that the response is stuck. The engineer should stop using the counter as a health check and keep it for display. For a timeout, the better signal is any event at all: the API sends events without text while Claude thinks, and the timer can reset on each one.